**`BetaManagedAgentsDeletedMemoryStore`**

`BetaManagedAgentsDeletedMemoryStore` is the object that the Claude API's beta Delete a Memory Store endpoint, `DELETE /v1/memory_stores/{memory_store_id}`, returns. It serves as confirmation that a `memory_store` was deleted. The object has three fields: `type`, `memory_store_id` and `id`. Of these, `id` is deprecated, and `memory_store_id` should be used in its place.